**Identifying error types in a TypeScript MCP server**

When a Model Context Protocol (MCP) server handles an error, it should establish what type of error it has by using proper type guards, meaning checks that confirm a value's type. That is the expectation in one TypeScript quality item: "Error handling uses proper type guards (e.g., `axios.isAxiosError`, `z.ZodError`)". The item belongs to the checklist in the Node/TypeScript guide of the mcp-builder skill in Anthropic's anthropics/skills repository. Because that guide targets v1 of the TypeScript SDK, `@modelcontextprotocol/sdk`, new servers should follow the v2 guide.